**Q: I logged in with `ant auth login --scope org:admin`, so I assume I can create a federation rule that mints `org:admin` tokens. Correct?**

Not necessarily. Your `org:admin` token is what lets you call the Claude API's beta `POST /v1/organizations/federation_rules` endpoint, but the scopes the rule grants are a separate matter. The rule's `oauth_scope` field is a space-separated list of OAuth scopes placed on the tokens it mints. With an OAuth token you can set, and manage rules with, `workspace:developer` or `workspace:inference`. For other scopes, `org:admin` among them, you may need a Console session instead.

```json
"oauth_scope": "workspace:developer"
```